**I do a lot of schema and query work in Postgres. I gather the Neon connector for Claude has named tools for schema comparison, migrations and query tuning. True?**

True. The Neon connector's Claude marketplace listing shows seven tools in this area. For schemas and database contents there are `compare_database_schema`, `describe_table_schema`, `get_database_tables` and `inspect_database`. Migrations have `complete_database_migration`, while query work has `explain_sql_statement` and `complete_query_tuning`. These names sit alongside the abilities that the listing describes: inspecting and diffing table schemas, applying migrations on a temporary branch before committing them, and tuning slow queries. The listing asks users to review and authorize actions before execution.